The files are on the server, and Danielle put them there herself last night. Still, a data analyst at her logistics company connects from Claude Desktop and sees `Ask your admin to check Claude’s installation on <host>`, with the line `Claude is installed on this host but didn’t pass its startup check.`

This card appears in SSH remote sessions on devices with `sshHostProgramsPreinstalled` on. Danielle diagnoses it in two steps.

1. She opens `ssh.log` in the logs directory on the analyst's device, not on the server, and finds the path and the reason there.
2. She runs the commands under **Check the result** in the install steps for the preinstalled programs. She runs them as the SSH user, the account that the analyst connects with.

One possible cause is that the SSH user can't run the file.